**I guessed a "done" status for my late result. Was that right?**

*Since the first reply to a slow tool says `"status": "running"`, I figured the finishing one must set some matching success value. How does Anthropic's example do it?*

It sets none. In Anthropic's Python async tool loop example for the Claude Messages API, a background call that succeeds gets this final result:

```python
{
    "type": "tool_result",
    "tool_use_id": tool_use_id,
    "content": future.result(),
}
```

The block has no `status` key at all. Here `future` is the finished `concurrent.futures` future of the background work, and `future.result()` is the string that the tool returned. The `tool_use_id` is the same one that the call's earlier running result used, so both results point at one tool call.